To spare users from retyping approval levels and escalation points, Anthropic's corporate-legal plugin first requests an existing document: a delegation-of-authority policy, a board-approved authority matrix or an earlier corporate-governance memo. When one is provided, Claude is told to pull out the company's identity, the size of the legal team and the escalation/authority structure, confirm those findings, and drop the matching questions. This opens the 2-minute company profile, Part 1 of the `/cold-start-interview` skill in anthropics/claude-for-legal, which runs regardless of module choice.